Counsel for a freight company plans to interview three dock workers about a supervisor's conduct. The supervisor is not in the union, but two of the workers are. He wonders whether that changes anything, since they are only witnesses.

The internal-investigation skill in the employment-legal plugin of Anthropic's claude-for-legal repository treats it as relevant. At intake, Claude asks whether the respondent, the complainant or any anticipated witness is represented by a union or covered by a collective bargaining agreement. A yes for any of them flags the matter for Weingarten research. The reason given is that representational rights at investigatory interviews may apply and change the interview protocol.

His two union witnesses are enough to fire the flag. The skill then calls for researching the NLRA and state public-sector labor statutes, and for holding interviews until the protocol is adjusted.